**Field map: placing seven OAuth values in a Managed Agents credential (Go SDK)**

Finishing an OAuth flow for Slack leaves an application with a handful of values. To let a Claude Managed Agents session (beta) reach Slack's MCP server at `https://mcp.slack.com/mcp`, those values go into a credential inside a vault, the object that holds credentials for MCP servers. The vault is made first with `client.Beta.Vaults.New`, and its ID is then passed to `client.Beta.Vaults.Credentials.New` and, later, to a session's `VaultIDs`.

Paths below start at `anthropic.BetaManagedAgentsMCPOAuthCreateParams`.

| Value in hand | Field | Written as |
|---|---|---|
| Access token | `AccessToken` | plain string |
| Expiry | `ExpiresAt` | `anthropic.Time(...)` |
| Token endpoint | `Refresh.TokenEndpoint` | plain string |
| Client ID | `Refresh.ClientID` | plain string |
| Scope | `Refresh.Scope` | `anthropic.String(...)` |
| Refresh token | `Refresh.RefreshToken` | plain string |
| Client secret | `Refresh.TokenEndpointAuth.OfClientSecretPost.ClientSecret` | plain string |

The ID and the secret belong to the same client, yet the secret is nested deeper, inside a union.

```go
credential, err := client.Beta.Vaults.Credentials.New(ctx, vault.ID, anthropic.BetaVaultCredentialNewParams{
    DisplayName: anthropic.String("Alice's Slack"),
    Auth: anthropic.BetaVaultCredentialNewParamsAuthUnion{
        OfMCPOAuth: &anthropic.BetaManagedAgentsMCPOAuthCreateParams{
            MCPServerURL: "https://mcp.slack.com/mcp",
            AccessToken:  "xoxp-...",
            ExpiresAt:    anthropic.Time(time.Date(2026, time.April, 15, 0, 0, 0, 0, time.UTC)),
            Refresh: anthropic.BetaManagedAgentsMCPOAuthRefreshParams{
                TokenEndpoint: "https://slack.com/api/oauth.v2.access",
                ClientID:      "1234567890.0987654321",
                Scope:         anthropic.String("channels:read chat:write"),
                RefreshToken:  "xoxe-1-...",
                TokenEndpointAuth: anthropic.BetaManagedAgentsMCPOAuthRefreshParamsTokenEndpointAuthUnion{
                    OfClientSecretPost: &anthropic.BetaManagedAgentsTokenEndpointAuthPostParam{
                        ClientSecret: "abc123...",
                    },
                },
            },
        },
    },
})
```

`MCPServerURL`, also a plain string, names the server that the credential is for. The outer `Auth` field is a union, and `OfMCPOAuth` selects its OAuth variant.